**Correcting Claude's own earlier wording**

Claude Sonnet 5.6 misspells a product name in its second reply, and the app fixes the spelling before sending the history back to the Claude API. Thinking blocks that already follow that reply become invalid, just as if a user message had been rewritten, relocated, removed, or slipped in. Touching text placed ahead of a thinking block inside the same message has that effect too, as does swapping a single word of a tool's description. The mechanism that catches these edits is the prefix check, run by models with preserved thinking.